**A Mac app that wants Claude Opus 5.6**

Consider a team shipping a macOS app, with an iOS companion, that hopes to use Claude Opus 5.6 or one of the Claude Fable models. A Claude Platform release on January 5, 2027 opened those models to apps on both systems that met one condition. The apps it covered were the ones using App Attest.